**TypeScript Agent SDK: how do I get `TodoWrite` instead of the Task tools?**

Set `CLAUDE_CODE_ENABLE_TASKS=0`. Wherever task tracking is available, Claude Code offers one of two alternatives. Normally it provides four Task tools: `TaskCreate`, `TaskGet`, `TaskUpdate` and `TaskList`. With that setting at `0`, it replaces them with the single `TodoWrite` tool, which manages a structured task list.

The choice only matters in sessions that have task tracking at all. In Claude Code v2.1.268 and later, bundled from TypeScript Agent SDK v0.3.268, these tools are available by default only on Claude Opus 4.7, Claude Sonnet 4.6, Claude Haiku 4.5 and earlier models. Every other model, including unrecognized model IDs, requires an opt-in.